**The repo's `.claude/settings.json` has `enableArtifact: false`. I added `enableArtifact: true` to my local settings to override it, but the tool is still missing. What gives?**

In Claude Code this setting works in one direction only. Any settings file can switch off the Artifact tool, which publishes session output as a private page on claude.ai, and no file can switch it back on.

Writing `true` is equivalent to not setting the key. It loses to a `false` in any other file, to the `CLAUDE_CODE_DISABLE_ARTIFACT` environment variable, and to your organization's admin setting. In your case the project file's `false` is what keeps the tool off, so nothing in `.claude/settings.local.json` can undo it while that value stays.